When something discussed in an earlier Claude chat never shows up in memory, and asking Claude to find that chat turns up nothing, check whether Claude used your linked accounts in it. Chats in which that happened are designed to be left out of both memory and past-chat search. The rule comes from Personal Finance, the Claude feature those linked accounts belong to, and it takes effect once the accounts have been used in the chat.